# Search Tools and Enrichment Tools in `/apollo:prospect`

The `/apollo:prospect` skill, part of the partner-built Apollo plugin for Claude Code and Cowork, builds a lead list from a description of an ideal customer profile (ICP). Between parsing that description and showing results, it calls four Apollo tools, alternating between searching for records and enriching them with more data. Two tools work on companies and two on people.

| Step | Tool | Inputs | Size |
|---|---|---|---|
| Search companies | `mcp__claude_ai_Apollo_MCP__apollo_mixed_companies_search` | `q_organization_keyword_tags`, `organization_num_employees_ranges`, `organization_locations` | `per_page` 25 |
| Enrich companies | `mcp__claude_ai_Apollo_MCP__apollo_organizations_bulk_enrich` | domains from the company search | top 10 results |
| Search people | `mcp__claude_ai_Apollo_MCP__apollo_mixed_people_api_search` | `person_titles`, `person_seniorities`, `q_organization_domains_list` | `per_page` 25 |
| Enrich people | `mcp__claude_ai_Apollo_MCP__apollo_people_bulk_match` | `first_name`, `last_name`, `domain`, `reveal_personal_emails` | up to 10 leads per call |

Both searches request 25 results per page, but they filter on different things. The company search filters by industry, headcount range and geography. The people search takes titles and seniority levels from the ICP, and its domain list is scoped to the companies that were just enriched.

The number 10 means something different in each enrichment step. For companies it is a selection: only the domains of the top 10 search results are enriched, and the revenue, funding, headcount and firmographic data that come back help rank those companies. For people it is a per-call limit: each call handles at most 10 leads, with `reveal_personal_emails` set to `true`, and a list longer than 10 is split across several calls. Before the people enrichment runs, the skill requires telling the user exactly how many credits it will consume.